**I limited linking to my own organization and now nobody can link**

*On my Claude Platform OAuth app, **Who can link** shows my organization's name followed by "only". I figured that lets my own team try linked billing. Why do even we end up with `access_denied`?*

That setting doesn't make an exception for your team. When **Who can link** reads "only" after your organization's name, no one at all can link the app, and your redirect URI receives `error=access_denied`. The `error_description` says `the user declined the request`, which hides the real cause.

To fix it, open the app's **Settings** tab, choose **Any Claude user**, and click **Save changes**. Then send the person to approve again using a new pushed authorization request. Linked billing is currently in beta.